Whether the steps are known in advance decides which tool Boris Cherny reaches for on long-horizon tasks, a question Ramp's Austin Ray put to him on Office Hours. Tending pull requests, repairing CI and rebasing automatically is repetitive, so Cherny gives that job to a loop. Optimizing a system is different, because one doesn't necessarily know what the next improvement will be; for that kind of open-ended work, the Claude Code creator uses a dynamic workflow.